Two separate gcloud sign-ins appear when a platform sets up Enterprise Frontier Safeguards (EFS), in beta on Claude models on Google Cloud (Google managed). `gcloud auth login` is a prerequisite, along with the `ant` CLI, `jq` and Terraform 1.9 or later. The second opens the sequence that creates the buckets:

```bash
gcloud auth application-default login
terraform init
terraform plan -out=efs.plan
terraform apply efs.plan
```

Those commands rely on the Terraform module for EFS buckets, which must already be extracted with `mkdir module && tar -xf download.tar -C module` and checked according to `module/cms-setup/README.md`.